**Q: Two-stage pipeline with Claude Opus 5.6 and Claude Fable 5.2 in one conversation. Which should go first if the second model needs the first one's thinking?**

Put Claude Fable 5.2 first. Reasoning travels in thinking blocks, and compatibility between these models depends on the direction of the switch:

| Switch | Earlier reasoning |
| --- | --- |
| Claude Fable 5.2 to Claude Opus 5.6 | Kept |
| Claude Mythos 5.2 to Claude Opus 5.6 | Kept |
| Claude Opus 5.6 to Claude Fable 5.2 | Dropped |
| Claude Opus 5.6 to Claude Mythos 5.2 | Dropped |

If Claude Opus 5.6 runs the first stage, the Claude API drops its reasoning for the Claude Fable 5.2 turn. The request still succeeds, so no failure alerts you to the drop.